Sixty-four subagents running at the same time became the default ceiling for a Claude Code session on December 16, 2026, up from the earlier 20. A lower figure of 32 applied where memory was 4 GB or less. Subagents are helper agents working within the session. Version 2.1.349 made the change, and choosing some other number was done by setting `CLAUDE_CODE_MAX_CONCURRENT_SUBAGENTS`.